Someone who has already authored a custom skill for upload to a workspace has no new file format to learn when storing skills in GitHub for Claude Managed Agents. What differs in the Managed Agents beta is delivery: an uploaded skill is attached through the agent's `skills` array, while a repository skill is discovered in a mounted repository. Both are written in one format, `SKILL.md`.